A help-desk ticket at a regional newspaper reads, "Can't open the file in our elections project in Claude." Fatima, on the help desk, has no screenshot and no idea which file the reporter means.

The Compliance API activity feed, `GET /v1/compliance/activities`, logs a failed attempt to access a file in a Claude project as `claude_project_file_access_failed` (object `ClaudeProjectFileAccessFailed`).

```
GET /v1/compliance/activities?activity_types[]=claude_project_file_access_failed
```

The record carries the required `claude_file_id`, which is the tagged ID of the file that the request tried to access, for example "claude_file_01HX...", and the required `claude_project_id`. Fatima keeps the records whose project ID matches the elections project, uses the optional `created_at` to find those near the time of the ticket, and reads off the file ID. Failed attempts on project documents are logged under a different type, `claude_project_document_access_failed`.